**I wrote a script that lists tags in the registry, picks an MCP tunnel chart, and runs cosign on it. It passes. Good enough?**

A pass there proves less than you want. Older signed releases of the Claude Enterprise MCP tunnel stack pass the signature check too, so your script could pick an outdated release and still report success.

Get four values from the MCP tunnel releases page instead of the registry: the chart version, the chart digest, the gateway digest (for the `tunnel-gateway` proxy image), and the client digest (for `tunnel-client`). Each digest starts with `sha256:`. Put those values in place of the placeholders in your cosign commands, and then use the same version and digests in every later install command.